**Fewer tokens up front, more fetching later**

A document moved from a Claude API prompt to a retrieval tool has not vanished from the task. The model may now use turns to fetch what it used to read directly, and the new arrangement may bring another call or more tokens somewhere else. This risk applies to all the input-token levers, namely trimming, deferral through tool search or skills, and narrower data access. Keep only those that an eval of the workload supports.